# Troubleshooting a TypeScript MCP chatbot client

These entries apply to a client modeled on the TypeScript version of the Model Context Protocol (MCP) "Build an MCP client" tutorial, which relays tools from an MCP server to Claude through the Anthropic Messages API.

**A tool that the server added mid-session is never offered to Claude.**
The client calls `await this.mcp.listTools()` once, immediately after it connects, and keeps that list. Later changes on the server are not followed by this client.

**A request is rejected after a tool returns a blank string.**
Empty text blocks are not accepted by the Messages API. Remove them from the converted tool result before sending it:

```typescript
content = content.filter(
  (block) => block.type !== "text" || block.text !== "",
);
```

**A follow-up question is rejected after an empty reply.**
The API also refuses an assistant message with no content. Once refusals and cutoffs are handled, a response whose `stop_reason` is not `"tool_use"` ends the loop, and it belongs in the history only under this guard:

```typescript
if (response.content.length > 0) {
  this.messages.push({ role: "assistant", content: response.content });
}
```

**The output ends with "[Reply cut off at the max_tokens limit]".**
The client appends this line and leaves the query loop when `response.stop_reason === "max_tokens"`. The tutorial's model, `claude-haiku-5-5`, thinks adaptively unless told otherwise, and `max_tokens` caps thinking plus the reply. The value has to leave room for both, and the tutorial sets it to 10000.

**Claude receives "[unsupported result type: audio]".**
This is intended. A result block that the model cannot take is replaced by the text `[unsupported result type: ${block.type}]`, with the block's type filled in, so that its presence is still visible to the model.